The risks scan in the business-pulse skill of Anthropic's Small Business plugin runs alongside the metric pulls and does not wait for them to finish. Among its triggers are overdue receivables from the ledger, meaning unpaid and more than 30 days past due. In HubSpot it flags stalled deals (open with no activity for 7+ days) and slipped deals (open with a `closedate` in the past). It also flags Gmail or Microsoft 365 threads that are `is:important` or contain escalation keywords.